**Cached without being marked**

An agent on the Claude API receives reasoning and a tool call, runs the tool, and sends the reasoning back together with the tool result. On that follow-up call the reasoning is cached along with the rest of the request content, and this occurs even when no explicit markers were placed. The developer could not have flagged it directly anyway, because `cache_control` is not allowed on this kind of content. That is how prompt caching treats thinking blocks.